Policy changes usually arrive as a sentence from the policy team and rarely as a rewritten document. The Claude Cookbook guide "Content policy enforcement with Claude" handles that one clause at a time: compile against the schema, reuse model-judged derived fields that already fit, and validate with the validator-driven repair loop. The current ruleset `active` is never edited in place, and the new pieces go into a new version, shown below in Python. The `addition` object is returned by `compile_single_rule(sentence, active, schema, context_schema)`.

```python
active_v2 = {
    "derived_fields": {**active["derived_fields"], **addition["derived_fields"]},
    "rules": active["rules"] + addition["rules"],
    "uncompilable": active.get("uncompilable", []),
}
```